Suppose an agent in Claude Managed Agents has to run a CLI inside its sandbox, and that CLI expects its secret in an environment variable. The same situation arises with SDKs and other services that authenticate this way. Since June 9, 2026, the secret can be injected into the sandbox securely from a vault. The vault feature that does this is environment variable credentials.